**Q: I want a live chart while a Zoom network test runs. Is the stats callback the right hook for that?**

Yes, with one caution. The notes to the Comprehensive Network Diagnostic Pattern, an example in the Zoom plugin in Anthropic's knowledge-work-plugins repository, recommend using the stats callback for realtime charting. That callback is the last argument to the Zoom Probe SDK's `prober.startToDiagnose`, and it receives `stats` objects while the diagnostic is in progress. The same notes say to keep the callback lightweight. The example's own callback does only one thing, storing each object in an array called `statsHistory`:

```javascript
(stats) => {
  statsHistory.push(stats);
}
```